**Q: Our connection dropped and our MCP client stopped hearing about resource updates. I figured the server would remember the subscription and carry on once we were back. Doesn't it?**

The client needs to subscribe again. In the Model Context Protocol (MCP) specification, revision 2026-07-28, a client receives change notifications (list changes, resource updates) by sending a `subscriptions/listen` request, whose reply is a long-lived stream. The state of that stream is scoped to the request that opened it. If the underlying channel is lost, the client re-issues the `subscriptions/listen` request.

Add that step to your recovery logic. As with the first subscription, the server sends `notifications/subscriptions/acknowledged` and then streams the notification types you requested.